A retry loop in a bicycle-courier startup's setup tool resends the same failed request five times and then gives up without explanation. The request registers a Google Cloud Storage bucket through the Admin API for customer-owned storage, part of Enterprise Frontier Safeguards (beta) on Claude Platform, and should create an External Storage, Anthropic's record of that bucket.

The failed response names its cause in `error.details.error_code`, so the tool can read that value and decide who needs to act.

With `unsupported_region`, the developer can fix the request: set `region` in `provider_config` to `us-east5`, or to another region listed under **Connect storage** in the Claude Console. With `provider_not_allowed`, customer-owned storage on Google Cloud Storage isn't available for the organization, and the next step is to contact the Anthropic account team.